**Do I need a job at the end of each Managed Agents session that copies what the agent learned back into the memory store?**

No copy job is needed. When a Claude Managed Agents agent writes files under `/mnt/memory/<store-name>/`, the directory where an attached memory store (public beta) appears, those writes are persisted back to the store. They also produce memory versions, the immutable `memver_...` snapshots recorded for each mutation, just as `memories.update` calls from your own code do.

Timing differs on self-hosted sandboxes. There the agent works on a local copy that the SDK worker reconciles with the store on an interval, so other sessions see a write only after the worker has synced it.